**Reading the cache counters in a Claude API response (TypeScript SDK)**

Prompt caching in the Claude API reuses a previously processed prefix of a request. Caching is a prefix match, so a change to any byte in the prefix invalidates everything after it. The way to learn whether the cache actually served a request is to read three fields on the response's `usage` object.

```typescript
const response = await client.messages.create({
  model: "claude-opus-5-6",
  max_tokens: 16000,
  cache_control: { type: "ephemeral" },
  system: "You are an expert on this large document...",
  messages: [{ role: "user", content: "Summarize the key points" }],
});

console.log(response.usage.cache_creation_input_tokens); // written to cache
console.log(response.usage.cache_read_input_tokens);     // served from cache
console.log(response.usage.input_tokens);                // uncached
```

Each counter carries its own price. Tokens counted in `cache_creation_input_tokens` were written to the cache and cost about 1.25x the normal input price. Tokens counted in `input_tokens` bypassed the cache and are billed at full price. Tokens counted in `cache_read_input_tokens` came out of the cache at a discount, and the size of that discount differs by model, so one figure cannot be applied to every model.

The read counter is the one that proves a hit. When several requests that appear to share an identical prefix all report zero for `cache_read_input_tokens`, something is altering the prefix without raising any error. This is called a silent invalidator. The usual culprits are a `Date.now()` call or a UUID placed in the system prompt, keys that come out in a non-deterministic order, and a set of tools that varies from one request to the next.